**Q: We had to skip a review pass on our migration because of budget. Does the Claude Code Migration Kit have a place to record that sort of thing, and what goes in it?**

It does: the deviation log, section 7 of the kit's `RULEBOOK.md` template. Every departure from the documented process gets one line there, including skipped passes, waived checks and untriggered defaults. Each line carries a `DEV-001`-style ID, a date, what was skipped or waived, and who sanctioned it. The template's table and sample row look like this:

```
| ID | Date | Deviation | Sanctioned by |
|---|---|---|---|
| DEV-001 | [date] | [e.g., Step 3 per-file review pass skipped — budget] | [who] |
```